**Briefing: tasks and collections in Craft for Claude**

*What Craft is.* Craft is a plugin with a Claude Marketplace page at claude.com/marketplace/plugins/craft, where its tagline reads "Notes & second brain". The page says users can manage tasks, create structured documents and build a personal knowledge base, all directly from Claude. This briefing covers the tools named for tasks and for collections.

*Task tools.* Task management is one of the three activities that Craft's page advertises, and four tools carry the `tasks` prefix. They are `tasks_get`, `tasks_add`, `tasks_update` and `tasks_delete`.

*Collection tools.* Eight tools relate to collections, and their names fall into three groups:

- One tool is named for collections as a whole: `collections_list`.
- Three are named for a collection schema: `collectionSchema_create`, `collectionSchema_get` and `collectionSchema_update`.
- Four are named for collection items: `collectionItems_get`, `collectionItems_add`, `collectionItems_update` and `collectionItems_delete`.

*Spelling of the names.* The collection prefixes are not uniform. `collections` is plural and entirely lowercase, `collectionSchema` is singular with a capital S, and `collectionItems` has a capital I and a plural ending. In every case an underscore separates the prefix from a lowercase verb.

*How the groups line up.* Craft's task tools and its collection item tools end in the same four verbs, namely get, add, update and delete. The schema tools differ, since they have create, get and update, and Craft's page names no tool for deleting a schema.